**Hi! Our export pipeline reformats JSON a bit, and now axt-verify says it can't rebuild the leaf for some Access Transparency events. What trips that?**

A leaf is the entry an event becomes in the transparency log (beta), and `axt-verify` reconstructs it from the event you supply. When reconstruction is impossible, the event fails with exit status `1`. Examples include a documented field whose value is not a string, a field name occurring twice, and a `type` that is either missing or an unrecognized variant of an Access Transparency type.

Check whether your reformatting introduces any of these. Unrelated rows are not the culprit: `axt-verify events FILE` skips rows of other activity types without failing them, so a mixed Activity Feed export is acceptable input.